A home-made spreadsheet tracks the eval for a Claude-powered event-seating planner. Each case runs three times, and the developer collapses the outcome into one green or red cell, hiding whether a case passed once or every time.

Repeating a prompt is called a rep in eval hill-climbing. Model outputs vary from run to run, and reps tighten the estimate. With more than one rep per prompt, a result is recorded as "k of N reps passed" instead of a single pass/fail, so a seating case would read "2 of 3 reps passed".

Reps pay off most on a small set, or whenever the budget for the loop has room. The count is a deliberate choice for the app's owner and should not be defaulted silently in either direction. Reps reduce only the noise they re-sample; an artifact built once and reused keeps its build variance.